**Resuming MCP webhook delivery after a lapse or restart**

After a webhook subscription lapses or its MCP server restarts, delivery has to begin again from somewhere, and the client provides that point. It sends the last position it persisted when it re-subscribes. On a live subscription the same value changes nothing, provided it is at or behind what the server has in flight. The server uses it only to initiate delivery and doesn't keep it afterward. In SEP-3415, the MCP Events Extension proposal created 2026-10-05, this value is the `cursor` parameter of `events/subscribe`.